Computer use is a Claude Platform capability that lets Claude see and operate a browser or a desktop. Its stated purpose is to automate work in applications that have no API. Anthropic lists it among the capabilities available to developers who access Claude's frontier models through the Messages API.